**Q: `results.jsonl` versus `trajectory/scores.tsv`: does the analyzer in a Claude hill-climb need both?**

Yes, because they answer different questions. In hill-climbing, where a Claude-powered app is changed round by round against a fixed eval, the analyzer is the subagent that proposes the next change. `results.jsonl` gives it the per-case score on every metric. `trajectory/scores.tsv` gives it history: how each case has moved across every prior round, which is how it can spot a case that has stayed flat. The condition on both files is the same. Pass only the rows for train cases, never the full files, so that the analyzer sees nothing from the held-out test split.